# Code review: a setup script for a Claude Code cloud environment

A developer proposes this setup script, which runs before Claude starts working, for a shared Anthropic-hosted environment:

```bash
#!/bin/bash
mkdir -p ~/.claude
cat > ~/.claude/CLAUDE.md <<'EOF'
Use conventional commit messages.
My token for api.example.com is <token>.
EOF
```

**The technique is right.** Writing `~/.claude/CLAUDE.md` from a setup script is how you add personal preferences to cloud sessions in an Anthropic-hosted environment without committing them to a shared repository. Claude Code loads the file as user instructions.

**Move it off the shared environment.** A script with personal preferences belongs on one of your own environments.

**Remove the token.** Anyone who uses an environment can read its setup script. Shifting the token to an environment variable has the same problem, because those are readable too. In an Anthropic-hosted environment, add it as a network secret: enter the key once on the environment, list `api.example.com` as a host, and the agent proxy attaches the key to requests for that host. Only a key the agent proxy can't attach stays in an environment variable.

The revised script keeps just the preference:

```bash
#!/bin/bash
mkdir -p ~/.claude
cat > ~/.claude/CLAUDE.md <<'EOF'
Use conventional commit messages.
EOF
```

**How to check it.** In the next cloud session, run `/context`. The file loaded if `/root/.claude/CLAUDE.md` is listed under **Memory files**.